An engineering lead is preparing feedback on a teammate's design spec. Some points concern confusing sentences, others missing cases, and she wants each one labeled by the kind of problem it addresses, using a fixed set of labels. The document-critique template in the playground plugin, published in Anthropic's claude-plugins-official GitHub repository, tags each suggestion with one of five categories: clarity, completeness, performance, accessibility or ux. The tag goes in the `category` field of the suggestion object. In the template's example, the suggestion "The description is too long. Consider shortening." carries this tag:

```javascript
category: "clarity",  // clarity, completeness, performance, accessibility, ux
```

The same five tags are named in the template's steps for pre-populating a critique playground, where each generated suggestion gets a category tag along with a specific line reference and clear, actionable text.